**A signaled Claude Code runner that keeps polling**

Suppose a Claude Code self-hosted runner has received one `SIGTERM` or `SIGINT` and is still polling and still serving its existing sessions, but accepts nothing new. That is the expected state of a deferred shutdown. The polling has a purpose: it stops the control plane from requeuing the sessions the runner still holds. A runner behaves this way when it was started with `--defer-shutdown-max-min`, which requires Claude Code v2.1.238 or later. This applies to self-hosted environments, in public beta for Team and Enterprise plans.